Two requests to Claude Sonnet 5.6 can take different amounts of time, because actual latency varies with how long the prompt is, how long the output is, and what thinking effort is used. The published label does not capture those factors. It only says how the model stands relative to the other models in the current lineup, which is why it is called comparative latency. For Sonnet 5.6 the value is Fast.